# Code review: a fork that was not a fork (TypeScript Agent SDK)

A pull request for an app on the Claude Agent SDK for TypeScript adds a "try another approach" step to a session that has been working on a JWT refactor:

```typescript
for await (const message of query({
  prompt: "Instead of JWT, outline how OAuth2 would work for the auth module",
  options: { resume: sessionId }
})) {
  if (message.type === "result" && message.subtype === "success") {
    console.log(message.result);
  }
}
```

**Comment 1: this call extends the original conversation.** With only `resume` set, `query()` continues the session named by `sessionId`. Branching requires `forkSession: true` next to `resume`. The SDK then creates a separate session that begins with a copy of the history and has a new ID, while the original keeps its ID and history.

**Comment 2: record the new ID.** The fork can be resumed later by its own ID, which is available as `message.session_id` on the system message whose subtype is `init`.

```typescript
let forkedId: string | undefined;

try {
  for await (const message of query({
    prompt: "Instead of JWT, outline how OAuth2 would work for the auth module",
    options: { resume: sessionId, forkSession: true, maxTurns: 5 }
  })) {
    if (message.type === "system" && message.subtype === "init") {
      forkedId = message.session_id;
    }
    if (message.type === "result" && message.subtype === "success") {
      console.log(message.result);
    }
  }
} catch (error) {
  console.error(`Session ended with an error: ${error}`);
}
```

**Comment 3: add a check.** Verify that `forkedId` is not equal to `sessionId`, then run a follow-up with `options: { resume: sessionId }` and see that it picks up the JWT work. Together these show that the original history was not modified.

**Comment 4: files are shared.** If this step later lets the forked agent edit code, those edits land on disk, where any session in the same directory will see them. A fork splits conversation history only, so use file checkpointing when file changes need to be branched and reverted.